**Q: I thought `.agent(...)` on a Claude Managed Agents session only accepted an ID string in Java. Our agent gets updated fairly often, so can the version go in too?**

It can. Besides `.agent(agent.id())`, the `SessionCreateParams` builder accepts a typed `BetaManagedAgentsAgentParams` that holds both the agent's ID and its version. Agents are versioned: an update that changes the agent creates a new version, and each version is immutable. The typed form states which of those versions the session references.

```java
var session = client.beta().sessions().create(SessionCreateParams.builder()
    .agent(BetaManagedAgentsAgentParams.builder()
        .id(agent.id())
        .version(agent.version())
        .build())
    .environmentId(environment.id())
    .build());
```

Import the class from `com.anthropic.models.beta.sessions`.